**Keeping secrets out of memory listing URLs**

Secrets and personally identifiable information should not be placed in the path filter used when the Anthropic Terraform provider lists memories from a memory store. The reason is that the filter's value becomes part of the request URL. This warning applies to `path_prefix`, the argument of the `anthropic_beta_bedrock_memories` data source that takes a value like `/notes/` and returns only memories beneath that path.